**Our ops team wants to know who started a given Managed Agents session on Bedrock. Does the session record a username or email?**

The example response of the beta Get Session (Amazon Bedrock) endpoint expresses identities as AWS IAM roles. Two fields carry them:

```json
"created_by": {
  "arn": "arn:aws:iam::111122223333:role/ExampleRole",
  "role_id": "AROAEXAMPLEID",
  "type": "role_actor"
},
"execution_identity": {
  "role_arn": "arn:aws:iam::111122223333:role/ExampleRole",
  "type": "aws_role"
}
```

For the creator, look at `created_by`, whose type is `role_actor` and which gives the role's `arn` and `role_id`. The separate `execution_identity` object has type `aws_role` and stores its ARN under a different key, `role_arn`. Both point to the same `ExampleRole` in this example.